**Couldn't download Claude's workspace** is one of several messages in Claude Desktop, connected to Claude for Government, that share a cause. The app could not download a complete, verified copy of the Cowork workspace or the agent helper (the component holding Claude Code) from `downloads.claude.ai`. The related messages are **Failed to start Claude's workspace** with a download error under it, and session start failures reading **Couldn't download Claude Code** or **Couldn't install Claude Code**. In Chat and Cowork before Claude Desktop 6.6395.0, the wording is "Host Claude Code binary not available".